Admins whose members used the standalone Claude Science app should check their Claude settings first, since not every app setting transfers. They should also expect that scientific database search, remote compute, and some other features might be unavailable for their organization. Two cases take a different path: HIPAA compliance means starting with the steps for HIPAA organizations, and zero data retention for Claude Code means separate steps that replace turning on **Chat and Cowork unified** and running **Set up**. After the transition there is no separate app to administer, because members work with Claude Science in Claude, currently in beta.